**Honest question from a paying customer: why does Anthropic cap my Claude API usage at all? Shouldn't more usage be welcome?**

Anthropic gives two reasons for limiting how much an organization can use the Claude API: mitigating misuse and managing capacity. Paying for usage doesn't exempt an organization, because the limits are set at the organization level according to its usage tier, which is assigned automatically from usage history and account standing. The design goal has a second half that matters to you: the limits are meant to prevent abuse of the API while having as little impact as possible on common customer usage patterns. If the standard limits for your tier are too low for your workload, you can request higher ones.